Before writing organization management code against an Anthropic SDK, check the release date of the installed version. Releases from August 26, 2026 on include the Admin API in every SDK language, and the entry point is the beta accessor `client.beta.organization`. For shell scripts or one-off administrative work, the same API is reachable without an SDK through the `ant` command-line tool, where the commands sit under `ant beta:organization`.